**Q: If I opt into Claude's fine-grained tool streaming beta, are the streamed tool arguments still checked as valid JSON before I see them?**

No. Fine-grained tool streaming, which Anthropic launched in beta on June 11, 2025, enabled Claude to stream tool use parameters without buffering or JSON validation. Skipping both was the definition of the feature, so code consuming that stream could not count on the API having validated the parameters as JSON.

The beta header that enabled it at launch was:

```
fine-grained-tool-streaming-2025-05-14
```

Although the header string carries 2025-05-14, the launch itself was dated June 11, 2025.